A reviewer on Claude Platform on AWS may be able to list Safety Cases (reviews of messages that automated safety monitoring flagged) and still be unable to read what the flagged prompts and responses said. Message content sits behind exactly one IAM action. Because that action reaches across the account, with no option to narrow it by workspace or region, its holder must be someone trusted with all of the organization's Safety Cases and flagged messages. The route is `GET /v1/compliance/review/items/{id}`, and the action is `RevealAccountComplianceReviewItem`.